When a postdoc in ecology asks an AI about her statistics, she gets a confident number and no way to see how it was reached. Her workaround is to redo every calculation by hand, which cancels out the time she saved.

Claude Academy's AI Fluency for Scientists (beta) course addresses this directly. One of its three stated learning outcomes is being able to ask for answers you can check, with the code, the assumptions and the sources shown. The other two outcomes are getting help analyzing sensitive data without sharing the data, and handing off a whole workflow and then testing whether you can trust the result.

By the end of the course, the postdoc should be able to request analysis in a form she can inspect.